Three is the most actions a weekly growth brief may recommend under Anthropic's Small Business plugin, on the grounds that a list of four becomes a to-do list nobody works through. Honesty about slow weeks follows similar logic: reporting "Nothing material changed" keeps the brief believable for the week when a real change arrives. Both instructions to Claude, no padding and no fourth action, appear in the marketing-monday skill's list of what not to do.